Planned rotation of the agent identity signing key in self-hosted Claude Managed Agents keeps two keys published for a while. Publish the new key first. Wait until every receiver, meaning each MCP server or gateway that verifies your agents' tokens, has it, and only then let your servers sign with it. The old key remains published until its tokens expire, and `published_key_files` is the setting to consult for that.